**The Explore agent's model in Claude Code 2.1.198**

Explore, an agent built into Claude Code, ran on haiku until version 2.1.198. From that release it inherits the model of the main session, capped at opus. A related inheritance change shipped alongside it: subagents and context compaction now take on the session's extended thinking configuration, which the changelog says improves output quality on delegated tasks.